**Planned multilingual code explanations for distributed teams**

Explaining code in multiple languages to teams spread across Japan, India and Vietnam was one item on a Japanese financial software company's list of future uses for an AI coding tool. Product discovery, test generation and site reliability engineering (SRE) operations were on the list as well, with the aim of covering the entire software development lifecycle. Anthropic's case study attributes this plan to Money Forward, and the tool is Claude Code.